A genealogy app's developer sketched a timer that would watch each user's archive-service token and renew it on expiry. What the app really needs is to hear about the renewals that go wrong.

Claude Managed Agents (beta) already does the renewing for `mcp_oauth` credentials, the OAuth tokens kept in a vault, which is the collection of credentials for one end user. Credentials are re-resolved periodically, both during a session and during the vault lifecycle, and re-resolution refreshes an access token that has expired.

A refresh can fail because the refresh token is invalid or because the OAuth server returns an irrecoverable error. The platform then emits `vault_credential.refresh_failed`. To be notified, the developer subscribes to the vault and credential webhooks. The handler for that event can call `mcp_oauth_validate` on the credential to diagnose the failure and decide how to respond.